A small podcast studio records its editorial calls on Zoom, and Tomasz, who handles its tooling, wants one running transcript of everything said, with no need to separate voices. He needs to know what shape the sound arrives in before he feeds it to his speech-to-text service.

In the Zoom Meeting SDK, the callback `onMixedAudioRawDataReceived(AudioRawData *data)` delivers mixed audio from all participants. The format is 16-bit PCM, mono, at 16kHz or 32kHz. Because the rate can be either value, the meeting-bots guide in the partner-built Zoom plugin for Claude passes the sample rate along with the buffer and its length:

```cpp
void onMixedAudioRawDataReceived(AudioRawData *data) override {
    transcriptionService.process(
        data->GetBuffer(),
        data->GetBufferLen(),
        data->GetSampleRate()
    );
}
```

The method belongs in a subclass of `IZoomSDKAudioRawDataDelegate`, which Tomasz subscribes once the bot is in the meeting.